An online shop generates long product descriptions through the Claude API with Opus 5.5, and the copywriters watch the text crawl in. Nearly all of the wait is the model writing, and the work calls for little reasoning.

Switching models may help. A smaller Claude model, such as Sonnet or Haiku, usually writes output tokens faster than Opus. That shortens tasks where most of the time goes to writing output rather than to the fixed cost of each call. In the Claude Cookbook's November 2, 2026 measurements at medium effort, the test agent's average task spent 5.6s on output tokens and 1.9s on per-call overhead with Opus 5.5, against 3.7s and 1.0s with Sonnet 5.5.

The shop should test Sonnet 5.5 and Haiku 5.5 on its own eval first. A smaller model can write more tokens for the same job and can be less accurate.